**Q: cloudflared log says `No ingress rules were defined`. Callers get HTTP 500. MCP tunnel on Claude Platform. Fix?**

That pair of symptoms means cloudflared has no local target. It has nothing on your side to hand the incoming request to, and the caller sees HTTP 500.

In an MCP tunnel stack on Claude Platform (research preview), two additions to the cloudflared service resolve it. Give cloudflared this argument:

```
--url http://localhost:8080
```

Then add this setting to the same service:

```yaml
network_mode: "service:mcp-proxy"
```

Here `mcp-proxy` is the tunnel's proxy service. Add both pieces to the cloudflared service, not to the proxy service, and keep the values exactly as shown.